`"updates"` is a beta value of `thinking.display`, the Claude Messages API field that sets which text thinking blocks hold. With it, reasoning blocks are empty and progress update blocks hold summary text. The request needs the `thinking-display-updates-2026-08-18` beta header.

```json
{"thinking": {"type": "adaptive", "display": "updates"}}
```